Claude 3.5 Sonnet, an Anthropic model, was deployed by Zoom within two weeks of its release. Anthropic's case study on Zoom says this put Zoom's customers among the first to benefit from the model's capabilities while keeping a secure foundation for Zoom AI Companion, the company's AI assistant. The study also reports, as a general outcome, that Zoom's features were enhanced within two weeks of new model releases.